**How to set up the Zoom plugin for Claude and find its guidance on custom PINs**

A developer who wants their own application to decide how PINs are generated and formatted can find the relevant mode in the partner-built Zoom plugin, which is part of Anthropic's knowledge-work-plugins repository on GitHub.

1. Install the `partner-built/zoom-plugin` directory as a local Claude plugin. Its manifest is `.claude-plugin/plugin.json`, and the bundled Zoom MCP connectors are defined in `.mcp.json`.

2. Before using the bundled MCP servers, export bearer tokens for the Zoom surfaces that Claude should use:

```bash
export ZOOM_MCP_ACCESS_TOKEN="your_zoom_user_oauth_access_token"
export ZOOM_DOCS_MCP_ACCESS_TOKEN="your_zoom_docs_mcp_access_token"
export ZOOM_WHITEBOARD_MCP_ACCESS_TOKEN="your_zoom_user_oauth_access_token"
```

3. If the project is still at the idea stage, run `/start`, the slash workflow that takes a Zoom app idea and routes it to the right product and build path. The `/setup-zoom-oauth` workflow covers choosing the auth model, scopes, and redirect flow for a Zoom app.

4. Open `skills/cobrowse-sdk/examples/byop-custom-pin.md`. This example from the cobrowse-sdk skill introduces BYOP, short for Bring Your Own PIN. As the page describes it, BYOP is the mode in which developers control both the generation of the PIN and its format inside their own application flow.

5. Follow the two references that the BYOP Custom PIN page lists, "Authorization (official)" and "Get Started", since the page itself contains only the definition of the mode and those pointers.